**VS Code additions for provider users and bookmarked text**

Users who run Claude Code in VS Code through Bedrock, Vertex, Foundry or a gateway received the Learn Claude Code checklist on January 5, 2027, with version 2.1.359. Anyone wanting to act on a passage selected inside the Bookmarks panel gained two options in that version as well, named Quote and Side question.